Two maintainers in the Model Context Protocol (MCP) project disagree about a decision, and weeks of discussion have not moved either of them. Ingrid, a contributor whose pull request is stuck in the middle, wants to know who can break the deadlock.

That falls to the Core Maintainers, who steer the MCP specification and the project's overall direction. They resolve disputes, they can veto a Maintainer's decision by majority vote, and they appoint or remove Maintainers, the people who steward individual areas such as SDKs or documentation.

Ingrid also asks whether a Core Maintainer would simply push a fix straight into the repository. Core Maintainers do have admin access to all MCP repositories. They nonetheless use the same pull-request workflow as outside contributors like her.